**Could someone paste a working Python snippet that gets `claude-sonnet-4-6` thinking from an OpenAI client? I keep guessing wrong.**

Here is the whole thing, using Claude's OpenAI SDK compatibility layer:

```python
import os

from openai import OpenAI

client = OpenAI(
    api_key=os.environ.get("ANTHROPIC_API_KEY"),
    base_url="https://api.anthropic.com/v1/",
)

response = client.chat.completions.create(
    model="claude-sonnet-4-6",
    messages=[{"role": "user", "content": "Who are you?"}],
    extra_body={"thinking": {"type": "enabled", "budget_tokens": 2000}},
)
```

The piece that matters is `extra_body`. Because the OpenAI SDK has no `thinking` parameter, the setting travels as an extra field in the request body. This `enabled` form is for models other than Claude 5 and later and Claude Mythos Preview, with Claude Sonnet 4.6 as one example. On Claude 5 and later models and Claude Mythos Preview, omit `thinking`, since it is on by default.